**Q: Am I right that the TRES analyzer only reports "largest movers" for Balance Trends and not for every balance report?**

Yes. In the general analysis pattern of tres-report-analyzer, a skill in the TRES Finance plugin for Claude Code, largest movers (the biggest absolute change) is listed specifically for Balance Trends. The other checks apply across the balance reports, which are Asset Balances, Historical Balance Format, V2, Archives and Balance Trends. For these the skill looks at total portfolio value, top holdings by fiat value, any zero-balance or negative-balance entries, and unverified tokens or missing prices.